Before a sprint starts, a technical producer at a studio that makes training simulations wants a checklist of what must be in place so her engineers can begin adding Zoom video to their Unity app.

The Zoom plugin for Claude, a partner-built plugin in Anthropic's knowledge-work-plugins GitHub repository, has a Unity Video SDK skill that lists three prerequisites:

- a Unity project with the packaged `ZoomVideoSDK.unitypackage`;
- a backend token endpoint;
- platform-specific permissions for microphone and camera on the target builds.

The package is required because the work consists of integrating the Zoom Video SDK wrapper into the Unity project. The endpoint is required because, in the skill's implementation path, the backend generates the short-lived Video SDK token. The permissions are platform-specific, so a studio that ships to more than one platform has to check microphone and camera access for each target build.